A new hire named Olu has one afternoon to get oriented before joining a browser video project for a fitness company, and he asks which few documents to read. The Zoom plugin's video-sdk/web skill, which covers the Zoom Video SDK for Web, lists three as its "Most Critical Documents":

1. **SDK Architecture Pattern** (`concepts/sdk-architecture-pattern.md`), the master document, with the universal 5-step pattern from creating the client to using features and listening to events.
2. **Common Issues** (`troubleshooting/common-issues.md`), for the most common problems: `getMediaStream()` returning undefined, video not displaying, and the deprecated `renderVideo()`.
3. **Singleton Hierarchy** (`concepts/singleton-hierarchy.md`), a 4-level navigation map showing how to reach every feature.

The skill says to read the architecture pattern first, so Olu should begin there.